# Porting table: self-hosted worker code across Python, TypeScript and Go

Teams that translate a Claude Managed Agents (beta) worker between SDKs need matching names and, in places, different values. A worker serves a `self_hosted` environment by claiming sessions and running their tools.

| Role | Python | TypeScript | Go |
| --- | --- | --- | --- |
| Polling, setup and tool runs end to end (most cases) | `EnvironmentWorker` | same | same |
| Hands you each claimed session, for example to launch a sandbox | `work.poller()` | `new WorkPoller()` | `environments.NewWorkPoller()` |
| Runs tools for one already claimed session, given its ID and a tool list | `client.beta.sessions.events.tool_runner()` | `client.beta.sessions.events.toolRunner()` | `client.Beta.Sessions.Events.NewToolRunner()` |
| Serve sessions indefinitely | `run()` | `run()` | `Run()` |
| Serve one claimed work item | `handle_item()` | `handleItem()` | `HandleItem()` |
| Idle option | `max_idle` | `maxIdleMs` | `MaxIdle` |
| Five minutes idle | `300` | `300_000` | `anthropic.Ptr(5 * time.Minute)` |
| No idle limit | `None` | `0` | `new(time.Duration)` |
| Concurrency option | `max_concurrent_calls` | `maxConcurrentCalls` | `MaxConcurrentCalls` |
| No concurrency limit | `None` | `null` | `-1` |

The single-item method expects work claimed by `ant beta:worker poll --on-work` or your own poller, and returns when the worker finishes with that session. It accepts `work_id`, `session_id`, `environment_id` and `work_secret` (TypeScript: `workId`, `sessionId`, `environmentId`, `workSecret`; Go: `WorkID`, `SessionID`, `EnvironmentID`, `WorkSecret`). Any omitted one comes from the matching `ANTHROPIC_*` variable.

Left unset, the idle wait is 60 seconds, and time spent on a `requires_action` stop reason is excluded.

Concurrency defaults to 1. Raising it lets calls from separate session threads overlap, which requires tools that are safe to call concurrently. A single thread still proceeds call by call, unless the session uses async tools. In that case only calls to the same built-in tool run one at a time, with `write` and `edit` treated as one tool.